**Q: If I move my MCP server from running locally to being hosted remotely, do I have to redesign the messages it sends?**

No. The Model Context Protocol (MCP) gives the job of moving messages to its transport layer, which is separate from what those messages say. The transport layer manages the communication channels and authentication between MCP clients and servers: it establishes the connection, frames the messages and keeps the communication secure. It hides those details from the protocol layer, so the same JSON-RPC 2.0 message format is used on every transport mechanism. Whether your server talks over stdio on the local machine or over Streamable HTTP from a remote host, the messages keep their JSON-RPC 2.0 format. What changes is the channel that carries them.